**Worked example: acknowledging a bug report with /draft-response**

Suppose a customer opens a support ticket about a bug that is disrupting their team's work. The /draft-response skill, part of Anthropic's customer-support plugin in anthropics/knowledge-work-plugins, has a five-part approach for issues and bugs: acknowledge the impact on the customer's work, state what is known about the issue and its status, provide a workaround if one is available, set expectations for the resolution timeline, and commit to updates at regular intervals.

The skill also supplies a fill-in template for the acknowledgment:

```
Hi [Name],

Thank you for reporting this — I can see how [specific impact] would be
frustrating for your team.

I've confirmed the issue and escalated it to our engineering team as a
[priority level]. Here's what we know so far:
- [What's happening]
- [What's causing it, if known]
- [Workaround, if available]

I'll update you by [specific date/time] with a resolution timeline.
In the meantime, [workaround details if applicable].

Let me know if you have any questions or if this is impacting you in
other ways I should know about.

Best,
[Your name]
```

The opening line thanks the customer and names the impact. The second paragraph confirms the escalation to engineering at a stated priority level and lists the known facts, with the cause included only if known and the workaround only if available.

The `[specific date/time]` placeholder should be filled according to one of the skill's style rules, which asks for specific dates and times rather than relative terms. The writer puts "by Friday January 24", not "in a few days".

The channel sets the size of the finished reply. Under the skill's length guidelines, a ticket response is 1-3 short paragraphs, structured and scannable. An email may run 3-5 paragraphs at most, and a chat or IM reply is limited to 1-4 sentences that reach the point immediately.